**Sales reps and the buying agent at Anthropic**

Anthropic's sales team built a buying agent on Claude Managed Agents (beta), the platform that handles hosting, session management and tool orchestration for an agent. The buying agent is a chat experience in which a prospective customer describes what their team needs, gets answers about pricing, security and data, and receives a recommended plan and seat count. For larger or more complex deals, it hands the buyer to a sales rep along with the full conversation details.

Carl Johnson, a sales development leader at Anthropic, described the effect on the sales organization in an article dated September 30, 2026, titled "How Anthropic's sales team rebuilt inbound with Claude Managed Agents." He named one change as the most impactful, and it had three parts. Reps received more informed leads. They converted those leads into sales opportunities more often than they had with the old contact form. And the deals closed about five days faster.

Johnson also described what a rep knows at the moment of hand-off. A rep who picks up a buyer from the agent begins the conversation with three things already in hand: what the customer needs, what the customer has been told so far, and how Anthropic can best help. Under the earlier process, a buyer filled out a form, a business development rep qualified the lead, and the lead then went to an account executive.

Johnson did not present the agent as the end of the work. In his words, "The buying agent is our first step toward agents across the whole customer relationship."